**Q: Our CI job runs Claude Code with the retry watchdog on, but it quit on a 429 after our gateway hit its spend cap. Isn't the watchdog supposed to retry forever?**

No. Setting `CLAUDE_CODE_RETRY_WATCHDOG` to `1` keeps Claude Code retrying `429` and `529` capacity errors past `CLAUDE_CODE_MAX_RETRIES`, but it has exceptions, and spend limits are one of them. For a request outside fast mode, Claude Code stops retrying when the `429` is for a usage-credit spend limit, or for a gateway spend cap that resets on a schedule. Your job hit the second case. This behavior requires Claude Code v2.1.239 or later. Fast mode requests are handled under separate rate-limit rules.